**Playbooks and templates for an on-call channel**

Teams setting up an on-call channel, and planning to have Claude Tag check dashboards or investigate alerts in Slack, can draw on reference playbooks, templates and a guided setup. These materials are collected in a GitHub repository under the anthropics organization called the On-call kit, located at https://github.com/anthropics/oncall-kit.